**The `cache_control` markers are there, so we're done?**

*I added `cache_control` to our Claude API requests and the code looks correct. Last week latency was great, and this week it crept up with no change I can spot. Where do I look?*

Look at the usage data, not the code. Markers in the source show that you asked for prompt caching; only usage shows whether calls are reading from the cache. Code review can miss a change to the model, the tools, a request setting or already-sent content, any of which can restart the cache.

Compare cache reads in usage between the good week and this one. If they have dropped and no cause is visible, use cache diagnostics, which show what changed.